**What's the earliest Sonnet version still in the current lineup, and is it cramped next to the 5.x ones?**

The lowest-numbered current Sonnet is Claude Sonnet 4.6, called with `claude-sonnet-4-6`. Its token limits are no smaller than those of the later versions. It has a 1M-token context window and a 128K max output, exactly matching the other three current Sonnet models:

- Claude Sonnet 5, `claude-sonnet-5`
- Claude Sonnet 5.5, `claude-sonnet-5-5`
- Claude Sonnet 5.6, `claude-sonnet-5-6`

Context window and max output therefore give no reason to prefer one current Sonnet version over another. For questions about feature support, such as vision, thinking or effort, query the Models API for each ID to get live capability data.